**What's inside a prompt or tool call frame, and what's left out? I'm deciding which parsers to build for Inference hooks.**

Build for text. Prompt and tool call frames are the payloads that Inference hooks, a Claude Enterprise feature, send to your AI security server for those two events. They let the server see:

- message text
- tool calls and their results
- text extracted from attachments

Three things never appear in these frames: system prompts, raw file bytes and raw image bytes. An image decoder or a binary file parser would have nothing to work on there. Whole files reach your server only through a separate file frame, part of the beta file checks, and only if an Owner turns on **Send file content**.